To fill in `ANTHROPIC_API_KEY`, a developer needs a Claude API key, which comes from console.anthropic.com. After creating an account or logging in to an existing one, the control to click is "Get API keys". The copied key then goes into `.env.local`, the configuration file used by the Claude Customer Support Agent quickstart in Anthropic's anthropics/claude-quickstarts repository.